Tool calls from a Managed Agents agent can wait on the client's approval or denial when the toolset's permission policy is `auto`. To manage such an agent as infrastructure, a team using the beta Anthropic Terraform provider sets a name, a model object and a `tools` list keyed by `agent_toolset_20260401`, all inside an `anthropic_beta_agent` resource:

```hcl
resource "anthropic_beta_agent" "reviewer" {
  name  = "Coding Assistant"
  model = { id = "claude-opus-5-6" }
  tools = [{
    agent_toolset_20260401 = {
      default_config = { permission_policy = { auto = {} } }
      configs = [
        { web_search = { enabled = false } },
        { web_fetch = { enabled = false } },
      ]
    }
  }]
}
```

The two `configs` entries switch off the web tools individually.